Someone who wants to take an idea and end up with a shareable website, dashboard, report or small web tool can find a plugin described for that purpose in the Claude marketplace. Its tagline reads "Build and share your AI work", and its name is Spacefast. The description of what it produces comes from the plugin's own marketplace listing.